**Our organization has a lot of Workspaces, and listing MCP tunnels on the Admin API gives me all of them mixed together. Can I see just one Workspace's tunnels?**

You can. `GET /v1/organizations/tunnels` takes an optional `workspace_id` query parameter that accepts a Workspace ID with the `wrkspc_` prefix and returns only the tunnels in that Workspace. Omitting it lists tunnels across all Workspaces, which is what you have been seeing.

```bash
curl "https://api.anthropic.com/v1/organizations/tunnels?workspace_id=wrkspc_01AbCdEfGhJkLmNpQrStUvWx" \
    -H 'anthropic-version: 2026-10-21' \
    -H 'anthropic-beta: mcp-tunnels-2026-05-19' \
    -H "Authorization: Bearer $ANTHROPIC_API_KEY"
```

This Anthropic Admin API endpoint is deprecated and will be removed after a migration window. New integrations should use `/v1/tunnels` on the Claude API.